The `claude_agent_sdk/hosting/` directory in Anthropic's claude-cookbooks repository deploys the research agent built in the notebook `00_The_one_liner_research_agent.ipynb`. It offers three tiers of hosting: local Docker, Modal and Kubernetes, with Modal as Tier 2. Across all three, the agent, the container image and the HTTP interface stay the same. Only the operational machinery around the container changes from one tier to the next.